**Default workspaces in a per-workspace usage report**

The default workspace is reported differently depending on the kind of organization. For a Claude Enterprise organization, which has just that one workspace, usage there shows a null workspace. For a Claude Platform organization, the default workspace appears with its own tagged workspace ID. Both behaviors belong to `group.workspace_id`, the field that records where usage occurred in the Claude API's `GET /v1/organizations/analytics/usage` response. Requests must include `group_by[]=workspace_id` for it to be filled. The endpoint is in beta, and organizations with HIPAA readiness enabled cannot call it.